**Question:** Hi, beginner here! The Claude Compliance API sent back `activity_types[].0: Input is not one of the permitted values.` I never typed a `.0` anywhere. Where did it come from?

**Answer:** The server added it to point at one element. When a query parameter's value fails validation, the Compliance API returns a 400 `invalid_request_error` whose message follows a pattern: first the parameter name, then the element's position if the parameter is an array, then the constraint that failed. In your message, `activity_types[]` is the parameter and `0` is the position. The rest says that the value there is not a supported activity type. Replace that value with a supported activity type and resend. Messages about non-array parameters have no position, as in `limit: Input should be less than or equal to 1000`.